**Follow-ups that don't travel with your work**

Aisha, an account manager, has a dozen follow-ups that she asked Claude to remind her about in Cowork tasks. Her company, which deploys Claude Desktop with its own model provider, announces that it is moving everyone's work to its own server. She assumes the follow-ups will move too.

They won't. A reminder in Claude Desktop stays with its task on her computer. It doesn't come along when the organization moves her work to its server, and an export of her work leaves it out as well. Claude Desktop does name the reminders that she asked for: in a notice after the move, or on the last screen of an import or export. Aisha reads that list and asks Claude to set each reminder again.